Background retries for dropped MCP servers were lengthened in version 0.3.327 of the Claude Agent SDK for TypeScript. After a connection to a Model Context Protocol (MCP) server dropped, the retries went on for about a day, where they had previously lasted at most about 27 minutes. The change had conditions: it covered most, not all, MCP servers that run on other machines and are reached by hostname over https.